**Governance and audit in SEP-3415**

SEP-3415, the Model Context Protocol (MCP) Events extension proposal created 2026-10-05, does not mandate any specific governance mechanism. Its design aims to make such mechanisms possible, and audit is one of them. All subscription state is owned by the client. As a result, an enterprise agent runtime can inspect the subscription registry kept by the client SDK, and it can log all actions that events trigger.